**Q: TypeScript complains when I pass my video element to `startShareView` in the Zoom Video SDK for Web. How do I get past it?**

Cast the element. The SDK's types expect `HTMLCanvasElement` even when a video element is the one used for screen sharing. The workaround in the partner-built Zoom plugin's web reference casts through `unknown` to `HTMLCanvasElement`:

```typescript
const video = document.getElementById('share-video') as HTMLVideoElement;
await stream.startShareView(video as unknown as HTMLCanvasElement, userId);
```

Here `stream` is the media stream from `client.getMediaStream()`, and `userId` identifies the participant who is sharing. The reference applies the same cast when sending a share from a video element, as in `stream.startShareScreen(video as unknown as HTMLCanvasElement)`.